**`server/discover` as the first stdio request from a modern MCP client**

`server/discover` is the Model Context Protocol (MCP) request that tells a client which versions a server supports. A modern client (revision `2026-07-28` or later, per-request `_meta`) cannot work with a legacy server (`2025-11-25` or earlier, `initialize` handshake). On the stdio transport, a modern client that may meet such a server SHOULD send `server/discover` before anything else so that the failure is deterministic. The client then shows the user an actionable error.